A head of operations at a retailer is preparing a board packet and dislikes the large warning at the top of the legal team's rule comparison. All it says is that part of a policy was left out on request. He asks counsel why the tool insists on it.

The policy-diff skill, in the regulatory-legal plugin of Anthropic's claude-for-legal repository, gives its reason directly: a compliance artifact built on an undisclosed scope exclusion looks like concealment in discovery. The skill does let users exclude a policy section, requirement or category, since they own the scope. What it requires in return is a visible "⚠️ SCOPE LIMITATION" banner. In the skill's words, the flag is the difference between "we scoped the review" and "we hid the problem." That is why the banner is meant to be permanent and carried into downstream artifacts.